**Is sending "please continue" enough after Claude Sonnet 5.6 runs out of tokens mid-tool-use?**

*The reply had two `tool_use` blocks, then an "interrupted" note.*

Not with tool calls outstanding. That note is a stand-in progress update (beta on the Claude API): a final `thinking` block that supported models, including Claude Sonnet 5.6, can return when a response stops on `max_tokens`, `model_context_window_exceeded` or `stop_sequence` shortly after a tool call or result.

Continue in two steps:

1. Send the assistant message back exactly as received, stand-in block included, with no edits.
2. Follow it with a `user` message holding a `tool_result` for every `tool_use` block in that assistant message. In your case that means two results.

With Resumable Messages turned on, the stand-in block doesn't appear.